**Building a lookup from agent IDs to Slack IDs**

A report that labels Claude Tag events with real Slack channels needs a table joining two ID systems, and Claude Tag API responses cannot fill it, since they never hold the `cagt_`-prefixed agent ID. One Activity Feed event puts `agent_id` next to `slack_team_id` and `slack_channel_id`, leaving the channel field empty when the subject is a workspace. That event is `ccr_agent_slack_binding_created`, and the lookup works only where the feed recorded it.